The account email of a Claude Code user became the subject of a new instruction in version 2.1.234 (August 17, 2026). From that release, Claude Code told Claude that the address was to be used only to identify the user. The instruction also said not to send the email to unrelated services, with one exception: the user asking for it to be sent.